# How to Move a Claude Tool Agent from Extended to Adaptive Thinking

Extended thinking is deprecated in the Claude API. An agent that moves to a model with adaptive thinking should recheck several assumptions about its tool loop.

1. **Stop expecting thinking before every first call.** Extended thinking always thinks ahead of the first tool call. Adaptive thinking does so only when the request calls for it.

2. **Prepare for thinking after tool results.** Under extended thinking, reasoning after a result requires a beta. Under adaptive thinking it appears whenever the result calls for it, on every model that has adaptive thinking.

3. **Handle thinking in the middle of a response.** Interleaved thinking, which alters where thinking blocks are placed, applies to both client tools and server tools. One response that uses server tools can have thinking blocks sitting between its calls. Chaining does not depend on the feature, because Claude can link calls together whether or not thinking is interleaved.

4. **Review `tool_choice`.** The values `auto` and `none` work under both thinking types, so they carry over. An extended-thinking agent could not use `any` or `tool`, which return a 400 error there. Adaptive thinking accepts them except on models that don't support forced tool use, but the response then has no thinking block.

5. **Keep `auto` if reasoning should come first.** Describe in the prompt when the tool should be called, and Claude can think before calling it.

6. **Enforce shapes with the features built for it.** Strict tool use or structured outputs will guarantee the form of the tool input or the answer.